**What's the real input size of a cached request?**

*I log Claude API usage and want one number for total input tokens. With prompt caching on, which field do I use?*

No single one of the three input fields gives it, so sum them from `usage`:

```text
total_input_tokens = cache_read_input_tokens + cache_creation_input_tokens + input_tokens
```

The first term covers tokens retrieved from the cache, the second covers tokens newly written to it, and the third covers tokens after the last cache breakpoint (the marker ending the cached part).

Take a request with 100,000 tokens read from the cache, nothing new being cached, and a 50-token user message after the breakpoint. It reports `cache_read_input_tokens` of 100,000, `cache_creation_input_tokens` of 0 and `input_tokens` of 50. The total processed is 100,050 tokens.